In a zoom of the claude-tag-oncall time chart, gaps are measured along the main chain only, from a step's end to the start of the next step under the same parent. Parallel steps are drawn as rows but never produce a gap. A gap gets a label when it is the largest in the range or at least 5% of it. A problem gap is a hatched span in the problem hue, never a solid bar, so a wait never looks like work. The caption states the zoomed range and names the largest main-chain gap and what the subject was waiting on.